Working by keyboard, a UX writer named Fatima wants to remove an old caption from a landing page mockup. She arrows down a list to the caption's row, presses Delete, and watches the hero image vanish instead.

This is a known limitation of Claude Design, where a design is a canvas of artboards holding layers such as text, shapes and images. In the properties panel's list of layers, Delete, Backspace and cut (Cmd+X, or Ctrl+X on Windows) act on whatever is selected on the canvas, not on the row she moved to. The arrow keys had only changed rows, and the image was still the selection.

Fatima presses Cmd+Z (Ctrl+Z on Windows) to undo. Next she moves to the caption's row and presses Return, which selects that layer on the canvas, and then Delete. A second Return on a text layer would start editing it.